**Stopping @-mention replies without stopping direct messages**

An admin can silence Claude's responses to @-mentions in one Slack workspace or channel while leaving one-to-one direct messages working for members who have connected a Claude account. The control is on that workspace's or channel's page in Claude Tag admin settings, first thing on the **General** tab. It is labeled **Enable Claude Tag in this workspace** or **Enable Claude Tag in this channel**, depending on the page. Enterprise organizations have it; most Team organizations get one switch on the **Slack** page instead.